Raw HTTP is one of the ways to drive Claude Managed Agents, a beta selected with the `managed-agents-2026-04-01` header value. Requests go to `https://api.anthropic.com`, and cURL is enough to send them. This approach is the one to use when raw requests are needed or when no SDK is in the project. Environments, agents and sessions each have a creation endpoint under that base URL:

```text
POST https://api.anthropic.com/v1/environments
POST https://api.anthropic.com/v1/agents
POST https://api.anthropic.com/v1/sessions
```